A freelance project manager wants one morning summary on his iPhone Home Screen that mixes his calendar, his email, and his task tool. His current workaround is opening three apps over coffee.

A custom widget from Claude for iOS, in beta on the Pro, Max, and Ultra plans, can show this, with one limit to plan around. Each widget can use one connected app (a connector). A scheduled task can combine content from more than one, so a summary that spans three apps should get its content from a scheduled task, which Claude sets up for content such as a morning digest. Each run counts toward his usage limits.

He is responsible for following the terms of the services his widget uses, including any limits those services place on automated access.